**Which Lumonic tools in Claude cover namespaces, entities, dimensions, schemas and discovery?**

Eight tools in the Lumonic plugin for Claude, which connects Claude to portfolio monitoring and reporting data, fall into those areas. For namespaces there are `namespaces_list` and `namespaces_list_relationships`. Entities are covered by `entities_list` and `entities_list_related`, and dimensions by a single tool, `dimensions_list`. The schema tools are `schema_groups_list` and `schema_list_properties`, and the discovery tool is `discovery_search_properties`. Lumonic's Claude marketplace listing names discovering entities, fields, dimensions, and metrics as one of the plugin's uses. It also says that Claude can access only the Lumonic workspaces and data available to the authenticated user.